An auditor who reviews medical transportation claims opens a state Medicaid site and finds no manuals on the main page, only links to separate pages for each specialty. The fraud-detection skill in Anthropic's healthcare plugin (anthropics/healthcare) calls such a page a hub, and its `state-policy/CRAWL.md` instructions cover the case. Claude follows 2–3 of the sub-pages most relevant to the skill's detectors, the deterministic checks it runs on claims, and captures the PDF links found there. The specialties named as relevant are Transportation/NEMT, Personal Care/HCBS, Physician, Pharmacy and DME. The instructions say not to crawl exhaustively: about 10–20 documents per state is the target.